When the auth callback returns an error in an Electron app using the Zoom Meeting SDK, two responses are called for. The app should fail fast, and the logs that it shows should be actionable. Joining or starting a meeting is meant to follow only a successful callback. This error-handling guidance comes from the guardrails of the Meeting SDK Electron authentication pattern in the partner-built Zoom plugin, part of Anthropic's knowledge-work-plugins repository.